Once a Claude Platform workspace exists, the location where it stores data at rest and runs endpoint processing (image transcoding and code execution, for example) is locked. That location is chosen during workspace creation, and currently there is a single choice, `"us"`. The setting that holds this value is called workspace geo, one of the two data residency controls alongside inference geo, and no later change to it is possible.